**Putting a participant's video on the page with Zoom's web SDK**

To show someone's video in a browser app built on the Zoom Video SDK for Web, the app obtains a VideoPlayer element and adds it to a container with `appendChild`. The deprecated `renderVideo()` method, which takes a canvas, should not be used, according to the video-sdk/web skill in the Zoom plugin (Anthropic's knowledge-work-plugins repository). The element comes from `stream.attachVideo()`, called with the user ID and a quality from the `VideoQuality` import of `@zoom/videosdk`.

```javascript
// Deprecated, don't use:
// await stream.renderVideo(canvas, userId, ...);

const element = await stream.attachVideo(userId, VideoQuality.Video_360P);
container.appendChild(element);
```